**Code review question: a teammate treats any non-error response from a compaction request as "we have a summary." Safe?**

It isn't safe. An on-demand compaction request (Claude API beta, `compact-2026-09-04`) can come back as HTTP 200 with an empty `content` array. The `compaction` block holding the summary is produced only when the summarization call ends normally, with text and without a tool call. Test `stop_reason` first, as in this Python SDK snippet:

```python
summary = client.beta.messages.create(
    model="claude-opus-5-6",
    max_tokens=16000,
    betas=["compact-2026-09-04"],
    messages=history,
    compaction={"type": "summarize"},
)
if summary.stop_reason == "compaction":
    history = [{"role": "assistant", "content": summary.content}]
```

Without that check, the code would overwrite `history` with an empty message. A missing summary is never fatal: in every such case you can keep the existing history, continue the conversation, and compact later.